Most Microsoft Entra tenants will not accept `https://api.anthropic.com` as an identifier URI, since an `https://` URI must belong to a verified domain of the tenant itself. The audience that represents the Claude API therefore uses `api://<APP_ID>`, which Entra accepts everywhere. From the Azure CLI, capture the new app's ID, apply the URI and the v2.0 token setting, and add a service principal with `az ad app create`, `az ad app update` and `az ad sp create`:

```bash
APP_ID=$(az ad app create --display-name claude-api-federation --query appId -o tsv)
az ad app update --id "$APP_ID" \
  --identifier-uris "api://$APP_ID" \
  --set api.requestedAccessTokenVersion=2
az ad sp create --id "$APP_ID"
```